No dedicated endpoint delivers Access Transparency events. The records of Anthropic employees viewing covered content share the Compliance API Activity Feed at `/v1/compliance/activities` with other activities, so a filter is what singles them out. In curl, with a Compliance Access Key stored in an environment variable, the call looks like this:

```bash
curl --fail-with-body -sS -G \
  "https://api.anthropic.com/v1/compliance/activities" \
  --data-urlencode "activity_types[]=anthropic_access" \
  --data-urlencode "limit=50" \
  -H "x-api-key: $ANTHROPIC_COMPLIANCE_ACCESS_KEY" \
  -H "anthropic-version: 2026-10-21"
```

The parameter doing the filtering is `activity_types[]`, and the activity type it names is `anthropic_access`.